**No `text` block in the response: check the token limit**

A Claude Messages API response can arrive with no `text` block at all when it stops with `stop_reason` equal to `max_tokens`. Thinking draws on the same allowance as the answer, so on a thinking model like `claude-opus-5-6` a single letter calls for something like `1024` tokens instead of `1`. The remedy is a second attempt with a larger limit. Set it through `max_tokens`, written `maxTokens` in Java and PHP and `MaxTokens` in C# and Go.